Thinking blocks and tool definitions are never part of a Compliance API session transcript. The rule is the same for local sessions, which run on users' machines, and for remote sessions, which run in the cloud. A transcript does carry user prompts, assistant responses as text output, and tool calls with their results, so an integration can read each `tool_use` input without receiving the definition of the tool that was called.